One search term in the move from 0.x to 1.x of the `anthropic` Python SDK returns a mix of code to change and code to keep. Where the argument receives a literal dictionary in braces, the upgrade applies to it. Where it appears as a helper argument in the form `output_format=Model`, 1.x did not change it and it stays. The term is `output_format`, and only its raw dict form, `output_format={...}`, is affected.